Getting set up on Vertex AI and sending a request to Claude are taught at the start of Claude Academy's course "Claude with Google Cloud's Vertex AI." The same group of lessons goes on to multi-turn conversations, system prompts and temperature, and then to response streaming, control of model output and structured data. Together with an opening lesson on accessing the API, this material makes up the module called "Accessing Claude with the API."